A bicycle parts distributor replaced its connect token last spring, and now the engineer clearing out a retired cluster finds a Secret name that isn't in the cleanup command.

On a Helm install of a Claude Enterprise MCP tunnel, these Secrets can hold credentials:

| Secret | Contents |
| --- | --- |
| `mcp-tunnel` | Certificate authority (CA) and server certificate, stored by setup |
| `tunnel-connect` | Connect token |
| `tunnel-setup` | Setup token |
| `tunnel-ca` | Your own CA |
| `tunnel-tls` | Your own server certificate |

A name changes when you replace a connect token or your own CA, so list what really exists, using the departing install's cluster context and name:

```bash
kubectl -n mcp-tunnel get secrets
```

Find `mcp-tunnel` and each Secret that you created for a token, CA or certificate. Then edit this command to name each one found:

```bash
kubectl -n mcp-tunnel delete secret mcp-tunnel tunnel-connect
```